The account team's setup guide is the complete procedure for setting a project's keys and buckets under Enterprise Frontier Safeguards (EFS, in beta) on Google Cloud's Agent Platform. Supplied by the Anthropic account team, it explains how to meet the requirements of the beta data controls API and how to opt the project in so that EFS uses the bucket. For supported models and enrollment steps, the reference is Google's EFS documentation at https://docs.cloud.google.com/gemini-enterprise-agent-platform/models/partner-models/claude/enterprise-frontier-safeguards.